An IT support technician, Farida, helps staff on Macs, Windows PCs and Linux workstations. Several people report that Claude Desktop can't connect to a remote machine over SSH, and she has been collecting screenshots of error cards. She wants a proper record of the connection attempts.

Claude Desktop keeps one in `ssh.log`, its record of SSH connections. Each user gets it by opening **Help > Troubleshooting** and choosing the item for their system:

* On macOS, **Show Logs in Finder**
* On Windows, **Show Logs in File Explorer**
* On Linux, **Show Logs in File Manager**

Desktop then puts a zip file of its logs in the user's Downloads folder. Farida reminds people to look through the files before sending them to her, as the logs can contain names and other details from their environment.